After a tricky debugging session last week, a web developer left Claude on a high setting for thoroughness and forgot about it. Today she is only renaming variables and formatting a changelog, and her allowance is shrinking faster than she would like. The setting to revisit is the effort level. Higher effort uses more tokens, and the selected effort level is one of the factors that affect usage. Choosing a lower effort level for routine tasks that don't need Claude's most thorough responses conserves both the context window, meaning the information Claude can work with in a single chat, and her usage limits. She can keep higher effort for hard problems. Lowering effort is also the route on models where thinking is always on, such as Claude Opus 5.5 and Sonnet 5.5.